**Can I just point my workflow at `@main` for the validate-plugins action, or use a version tag if I want something steadier?**

Neither is allowed. The RELEASING.md file for the validate-plugins GitHub Action in anthropics/claude-plugins-community, which validates Claude plugin marketplace repositories in CI, says that consumers **must pin to a full commit SHA**, not `@main` and not a tag.

The reason is security. A branch and a tag are both mutable refs, meaning names that can be moved to point at different code later. If a consuming workflow follows such a ref, anyone who can push to anthropics/claude-plugins-community can run arbitrary code in the CI of every consumer. A full commit SHA names one specific commit, so a later push does not change what your workflow runs.